While designing a fitness-coaching app, a developer sketches a handler that waits for Anthropic to announce when a gym stops paying for its Claude usage. The handler would flip a flag in the database and pause the gym's plan.

No such notice arrives. With Linked billing, part of the Claude Platform OAuth beta, a customer can unlink your app at any time on their Linked platforms page (platform.claude.com/keys/linked-platforms), and Anthropic doesn't tell you. Your product has to check link status itself.

From your back end, call `GET /v1/user_profiles/{id}` for the customer's user profile, authenticated as your app's operator service account. You decide when that check runs: after a refused request, before billing the customer, or on a schedule. The coaching app replaces its waiting handler with one of these checks.